A coding assistant built on the Claude API often needs both shell access and file editing. Anthropic defines one tool for each job, and the developer's application executes both of them. For file work, the declaration uses type `text_editor_20250728` with the name `str_replace_based_edit_tool`. For shell work, it uses type `bash_20250124` with the name `bash`. The two pairs are fixed and are written exactly as shown:

```json
[
  {"type": "text_editor_20250728", "name": "str_replace_based_edit_tool"},
  {"type": "bash_20250124", "name": "bash"}
]
```